A function call that an AI model misreads or executes wrongly does more than break a conversation; it costs the customer money or harms their reputation. That was the reasoning of Vambe co-founder Diego Chahuán, whose platform relies on function calls to carry out business actions such as payments and bookings. He named reliability in this area as the main thing separating Claude from alternatives: "Claude got this right far more consistently than other models." Vambe's improvement arrived with Sonnet 3.5, according to the Claude Platform case study.